A margin figure that nobody can account for may trace back to an invoice whose cost was divided equally among jobs with no evidence for doing so. Such a division is made up, however tidy it looks. For that reason, Claude is told not to default to an even spread when one vendor invoice covers several jobs. The prohibition appears under job and class splits in the coding rules of the ap-processor skill in Anthropic's small-business plugin.